**Q: We're on a Team plan and want Claude Code cloud sessions on our own servers. Where's the switch?**

An Owner of your organization has to turn it on, because Claude Code self-hosted environments are off by default. The setting is **Allow self-hosted environments**, on the **Cloud environments** admin page at claude.ai/admin-settings/cloud-environments. It requires cloud sessions, the Claude Code sessions that run somewhere other than a developer's machine, to be enabled for the organization.

The feature is in public beta for Team and Enterprise organizations, so your plan qualifies. It is unavailable if the organization has Zero Data Retention enabled or the HIPAA configuration applied. Claude Code also refuses to start ultrareview while this setting is on.